**A list of ideas arrived, but the file is unchanged**

A developer types "Can you suggest some changes to improve this function?" hoping for modified code, and receives advice. With current Claude models, such as Claude 4.6 and later models and Claude Haiku 4.5, this sometimes happens because the request literally asked for suggestions. Rewriting it as "Change this function to improve its performance." leads Claude to make the changes, as does a command like "Make these edits to the authentication flow." The trait behind this is precise instruction following, and the remedy is explicit instructions.